**Huge Google Drive, many years of files. Should I point Claude in Chrome at the whole thing at once?**

Starting smaller is the better approach for a very large Drive. Ask Claude in Chrome, the browser extension, to begin with one section: a single folder, just your Downloads, or only the files from the past year. That first pass shows you how Claude organizes things before you hand it everything. A first request might be, "Organize only my Downloads folder in Google Drive for now." After you have looked at the result, expand to other sections and eventually to the whole Drive.